**Which cost figure to display**

A hiking-guide publisher wants a pie chart of what each trail write-up cost, with one slice for the maps helper, one for the wildlife helper and one for the coordinator. The developer plans to print the sum of the slices in the middle as the total.

That sum would be wrong. In a Claude Managed Agents (beta) multiagent session, every agent runs in its own thread, and the per-thread `usage.list_cost` figures do not add up to the session total. Two things separate them: the session figure additionally includes session running time, and each figure is rounded independently.

The number in the middle of the chart should be the session-level `usage.list_cost`, which is the authoritative one. Thread figures can still size the slices, with the caveat that `usage` is an optional field on a thread.